The `text_stream` attribute of a stream in the Anthropic Python SDK is what a `for` loop iterates over to show Claude's text live. The stream comes from `client.messages.stream()`, used in a `with` statement, and each pass of the loop receives another piece of the Messages API response text:

```python
client = anthropic.Anthropic()

with client.messages.stream(
    max_tokens=1024,
    messages=[{"role": "user", "content": "Hello"}],
    model="claude-opus-5-6",
) as stream:
    for text in stream.text_stream:
        print(text, end="", flush=True)
```